Can an organization adopt a Claude API feature that lacks zero data retention (ZDR) eligibility and keep using its ZDR-eligible features as before? For one feature on `/v1/messages`, the answer is yes: using it does not affect those other features. Its own retention does cover the full conversation it holds, along with any async tool calls (the wait tool or `status: "running"` results) running there. That feature is message threads, requested with `thread`.